**I'm new to Anthropic's Customer Support plugin and two skill names blur together for me. What's the difference between `customer-research` and `response-drafting`?**

One is about finding the answer, and the other is about saying it to the customer.

The `customer-research` skill covers multi-source research methodology, source prioritization and answer synthesis, meaning how to look across several sources, rank them and combine them into one answer.

The `response-drafting` skill covers communication best practices, tone guidelines and templates for common scenarios. Both belong to the set of five skills in the plugin, alongside `ticket-triage`, `escalation` and `knowledge-management`.